**Side by side: a reviewer that only reads and a tester that runs code**

Two specialists in a Claude Managed Agents (beta) code-review team show how far agents in one multiagent session can differ. Each is created separately with `client.beta.agents.create` in the Python SDK and has its own model, `system` prompt and tools.

| | Concurrency reviewer | Test writer |
|---|---|---|
| Model | `claude-sonnet-5-6` | `claude-sonnet-5-6` |
| Receives | Changed file paths and the invariants that must hold | Module path, behavior to pin down, test command |
| Work | Looks for unsynchronized shared state, lock ordering, non-atomic read-modify-write, retries without idempotency | Writes focused tests and runs them |
| Reports | file:line, the interleaving that triggers the bug, a suggested fix | Pass/fail, relevant output, paths of files added |
| Boundary | Reviews only the files it is pointed at | Leaves non-test code unedited |
| Special case | Says plainly when it found nothing | Reports code under test that looks wrong |

The reviewer's `description` presents it as read-only and names its targets: race conditions, deadlocks, lost updates and retry/idempotency bugs. The lead that coordinates both runs on a different model, `claude-opus-5-6`.

Their tool entries scope `agent_toolset_20260401` from opposite starting points. The reviewer begins with everything disabled and enables three tools:

```python
tools=[{"type": "agent_toolset_20260401",
        "default_config": {"enabled": False, "permission_policy": {"type": "auto"}},
        "configs": [{"name": n, "enabled": True} for n in ("read", "glob", "grep")]}]
```

The test writer begins with everything enabled and removes two, which leaves it able to edit and run code without web access through those tools:

```python
tools=[{"type": "agent_toolset_20260401",
        "default_config": {"enabled": True, "permission_policy": {"type": "auto"}},
        "configs": [{"name": n, "enabled": False} for n in ("web_fetch", "web_search")]}]
```